A fallback setting that names `claude-opus-5-5` is one thing to change when leaving Claude Opus 5.6 for Claude Fable 5.2; substitute a model from Claude Fable 5.2's permitted fallback targets. Prefix-check testing can be skipped if the code already passes on Claude Opus 5.6, since Claude Fable 5.2 looks for the same edits to earlier turns. After planning for the steps that differ, follow the Claude Opus 5.5 migration, which mostly applies because prices, rate limits and default effort match across the two Opus models. The ID being replaced is `claude-opus-5-6`.